**Handling a stop that has nothing to resume with**

Code that continues interrupted Claude API responses has to allow for a missing token. Reaching `max_tokens`, hitting the server timeout, and stopping with `pause_turn` are the three stops at which the API can pause the turn and supply a resumption token, yet a brief response might not receive one. The reason lies in the purpose of the feature: Resumable Messages, which is in beta, was designed for long responses.